The komoot connector for Claude can present its results as a widget, either an interactive map or a carousel. The widget shows route details, photos, distance, elevation, duration and difficulty, and it includes links to komoot. The connector lets Claude find outdoor routes and highlights from komoot, and this display is an available way of showing what was found.